`advisor` is the member of the `multiagent_20261001` block that gives a Claude Managed Agents (beta) agent an advisor, a model it consults mid-turn. It sits in the same `multiagent` block as `workflows` and `subagents`, with the advisor's model in place of the dots:

```text
advisor: {"type": "enabled", "model": ...}
```

This member is the only place for an advisor on this type. A `{"type": "advisor"}` entry never goes in `subagents.predefined_agents`. Advisor models are not available on Amazon Bedrock.